The description of the Workflow tool is the real behavioral contract in Anthropic's Python example of an orchestration mode, a Claude API session switch that makes parallel subagent fan-out the default. It has four parts:

- the opt-in rule, which says when the tool may be used;
- standing consent, which applies only while the mode is on;
- granularity guidance, for deciding how large the fan-out should be;
- quality patterns the model can reach for: a verification wave, a completeness critic and multiphase sequencing.